Design drift, meaning departures from a design system, builds up quietly between sprints, so a design-system team benefits from a single link showing the report and how many high-severity items are still open. Claude Cowork provides that when asked to publish the drift report as an artifact and keep a running tally. To bring it up to date, run the review skill (for example a custom `/drift-review`) again or put it on a schedule.